**Timeline: how one newsletter review changed Claude Tag's instructions at Anthropic**

Anthropic's August 28, 2026 post on employee use of Claude Tag, which brings Claude into chat tools like Slack, recounts a newsletter review in the company's marketing legal review channel. The events ran in this order.

**Starting conditions.** In that channel Claude Tag had access to three sources: the company Slack, an internal knowledge index and the public web. That access let it help check factual statements in marketing content, in addition to spotting issues for legal such as unsubstantiated marketing claims.

**The first pass.** Claude reviewed the newsletter and flagged three key items.

**Minutes later.** Without being prompted, Claude resolved one of the three. It had found the information it needed in internal documents.

**Counsel's request.** Molly Villagra, a product counsel on Anthropic's legal team, wanted that behavior to become the default. She tagged @Claude in the channel and wrote: "Your three bullets are good callouts, but they can all be verified by you. Will you try to verify these things in real time when you flag them in the future?"

**The instruction update.** Claude Tag added the request to the set of instructions it follows in all future reviews, which allows it to improve with channel feedback in real time.

**A weekly routine.** This feedback loop inspired Villagra to create a new routine. She instructed Claude to review the week's counsel feedback each Friday and to propose an update to the shared instructions for her approval.